Four jobs come up while consuming a Claude API stream in which a refused request may pass to another model: note the starting model, note any replacement, show the text, and report the outcome. Under the server-side fallback beta (header `server-side-fallback-2026-07-01`), those jobs map in order to `message_start`, `content_block_start` with a `fallback` block, `content_block_delta` with a `text_delta`, and `message_delta`. A Python SDK loop over the streamed response `stream` separates them with `match event.type`:

```python
model = None
for event in stream:
    match event.type:
        case "message_start":
            model = event.message.model
        case "content_block_start":
            if event.content_block.type == "fallback":
                model = event.content_block.to.model
        case "content_block_delta":
            if event.delta.type == "text_delta":
                print(event.delta.text, end="", flush=True)
        case "message_delta":
            print(f"\n{model} {event.delta.stop_reason}")
```